# Troubleshooting: a `Notification` hook stays silent in a Claude Agent SDK session

**Symptom.** You registered a callback for the `Notification` event in the Claude Agent SDK (Python or TypeScript), and a notification you expected never reaches it.

**Cause 1: the type comes from interactive UI.** Claude Code emits `idle_prompt`, `auth_success`, `elicitation_dialog` and similar types from its interactive interface. An SDK session doesn't run that interface, so these types never trigger the hook there. No change to the callback will make them arrive.

**Cause 2: the SDK is too old for `permission_prompt`.** This type needs TypeScript Agent SDK v0.3.233 or later, or Python Agent SDK v0.2.139 or later. Check the installed version.

**Cause 3: the permission request hasn't waited long enough.** `permission_prompt` isn't sent at the moment a permission request appears. Claude Code runs the hook once the request has been waiting on your `canUseTool` callback for about six seconds.

**What an SDK session does deliver:**

| Type | When the hook runs |
|---|---|
| `permission_prompt` | A permission request has waited about six seconds on `canUseTool` (versions above) |
| `elicitation_complete` | User-prompt elicitation flows |
| `elicitation_response` | User-prompt elicitation flows |
| `plugin_notification` | A mod calls `$.ui.notify` |

**Seeing what arrives.** Every notification has a `message` field holding a human-readable description, while `title` is optional and may be absent. A small Python callback can print both:

```python
async def notification_handler(input_data, tool_use_id, context):
    print(input_data.get("title"), input_data.get("message", ""))
    return {}
```